A finance analyst at a consulting agency wants a dashboard showing the company's Zoom Phone plans, and she has asked a developer to pull the data. The developer finds two relevant endpoints, List plan information and List calling plans, and wants to know whether each needs its own permission.

One scope covers both. The Zoom plugin in Anthropic's knowledge-work-plugins repository includes a reference that maps Zoom endpoints to granular OAuth scopes, the permission strings an app requests, and its Phone Plans group has just these two endpoints. Each is listed with the same read scope, in an admin and a master variant:

```
phone:read:list_calling_plans:admin
phone:read:list_calling_plans:master
```

The group lists no write, update or delete scopes, since both of its endpoints are listings.